Silent failure is worse than having no connector at all, so an integration should announce its breakdowns. Each added component can fail unwatched, so fewer is better. An owner will neither debug an integration nor hire someone to, so it should need no upkeep. Read-only access, where feasible, limits reach and consequences, and per-task charges are avoided without the owner's agreement. Claude applies these five tie-breakers between workable build paths under the build-connector skill of Anthropic's Small Business plugin.